**Connecting a registered Entra app to the Outlook add-in**

Once an organization has registered its own Entra application, Claude for Outlook has to be told which app to use, and that happens in the manifest. Only URLs starting with `https://pivot.claude.ai/?m=` are edited, and all of them must be. Lines pointing to a URL through `resid` stay as they are, as do icon and support URLs. Each matching URL receives `&amp;graph_client_id=YOUR_CLIENT_ID` just before its closing quotation mark, using the client ID shown on the app's Overview page. The saved manifest is then uploaded and deployed with its new `graph_client_id` value.